Right after installation, no Slack channel has Claude in it, since the install itself adds the app nowhere. A channel's complete history stays out of reach until Claude is added there, though public-channel content can still turn up through workspace search, the same as with any app granted the search scope. Reading and posting are confined to direct messages and to channels where it has been added. These limits describe the Claude Slack app that a workspace installs for Claude Tag.